Marisol leads product at a small logistics software company. Her team's backlog, requirement documents, customer comments and quarterly goals all live in one product management platform, and she is tired of pasting pieces of it into chats whenever she wants Claude's help.

The platform her team uses is Craft.io, which is listed in the Claude marketplace at claude.com/marketplace/plugins/craft-io. The listing describes connecting Claude directly to a user's Craft.io data to manage the end-to-end product lifecycle. It names five areas: the backlog, PRDs (product requirements documents), customer feedback, roadmaps and strategic OKRs (objectives and key results). Because the connection goes directly to the data, it covers the material Marisol has been copying by hand. The marketplace page carries an "Add to Claude" link, which opens in a new tab.